When the needed beta is not available for a deployment, a Claude developer who must compact history or define a tool mid-conversation can measure and decide, or freeze and replay. The constraint comes from preserved thinking, which expects the conversation ahead of a replayed thinking block to be unchanged, and these changes otherwise have no append-only form. Two newer betas add one where they are offered. In-message tool definitions come with `inline-tools-2026-09-15`, and on-demand compaction comes with `compact-2026-09-04`.